When several events sent to PagerDuty's Events API v2 should be grouped together, they need to carry an identical key, and that key is unique per incident. In the `/v2/enqueue` body documented by the claude-tag-plugins `pagerduty-api` skill, the field holding it is `dedup_key`. It sits beside `routing_key` (the integration key) and `event_action` at the top level of the request.

```json
{
  "routing_key": "<32-hex-char integration key>",
  "event_action": "acknowledge",
  "dedup_key": "..."
}
```